**Briefing for an accounting firm: what NumbersGame MCP offers a team**

**Purpose.** NumbersGame MCP, also called Numbers Game, links QuickBooks Online and Xero books to Claude. According to its Claude marketplace listing, the aim is that someone can put a question about a client's ledger to Claude and then act on the reply within that conversation.

**Intended users.** The listing describes the product as built for bookkeepers and accounting firms, and it names three features for them:

- Several client companies can be connected under one login.
- Team members can be invited with per-user access, limited to only the companies they work on.
- Every tool call, meaning each action that Claude takes through one of the product's tools, is kept in a log.

**Actions that change or send things.** Partners should know that the product is not read-only. On top of creating and updating records, it can apply credits and convert a purchase order to a bill. It can void or delete entries that shouldn't be in the books. It can email invoices, estimates and purchase orders to the customer, and it can attach supporting documents to any record.

**Requests that cannot be met.** Not every connected company can answer every request. The listing states: "Claude tells you plainly when a company's ledger or subscription tier can't answer a request, rather than guessing." This is the listing's own claim, and it is not tied to a named Claude model version. It identifies two possible limits, the company's ledger and its subscription tier, and both belong to the individual company being asked about.